**We're on Claude Platform on AWS. Do I retrieve a user profile with a bearer API key like in the standard Claude API example?**

The AWS version of the call uses SigV4 request signing with your AWS credentials and goes to a regional AWS host:

```bash
curl https://aws-external-anthropic.$AWS_REGION.api.aws/v1/user_profiles/$USER_PROFILE_ID \
    -H 'anthropic-version: 2026-10-21' \
    --aws-sigv4 "aws:amz:$AWS_REGION:aws-external-anthropic" \
    --user "$AWS_ACCESS_KEY_ID:$AWS_SECRET_ACCESS_KEY" \
    -H "x-amz-security-token: $AWS_SESSION_TOKEN" \
    -H "anthropic-workspace-id: $ANTHROPIC_AWS_WORKSPACE_ID"
```

The `--aws-sigv4` option names your region and the service `aws-external-anthropic`, and `--user` passes the access key ID and secret access key. The session token goes in the `x-amz-security-token` header and the workspace ID in `anthropic-workspace-id`. `USER_PROFILE_ID` is the ID (`uprof_...`) of the user profile, the record of an entity your platform serves.